An organization on Claude Platform on AWS is a valid place to create user profiles, the end-customer records whose IDs attribute Claude requests, when the traffic runs on Amazon Bedrock or Vertex AI. It stands as an alternative to a Claude API organization for those two platforms. Microsoft Foundry is handled differently: its profiles are created in a Claude API organization. Whichever organization holds the profiles, the AWS account or Google Cloud project is linked to it before an ID is sent.